# Worked example: importing a whiteboard into a new project

A developer is building a small Zoom app that turns a file into a Zoom whiteboard and places it in a newly created project. To work out the OAuth scopes, the developer consults granular-scopes.md, the endpoint-to-scope reference in the oauth skill of the partner-built Zoom plugin in Anthropic's knowledge-work-plugins repository.

The app uploads a file for whiteboard import, which the reference pairs with `whiteboard:write:file`. It creates a new whiteboard by import under `whiteboard:write:import` and checks the import status under `whiteboard:read:import`. For the project, it needs `whiteboard:write:project` to create it and `whiteboard:write:project_whiteboard` to move the whiteboard in. The unsuffixed list has five entries:

```
whiteboard:write:file
whiteboard:write:import
whiteboard:read:import
whiteboard:write:project
whiteboard:write:project_whiteboard
```

Each of the five is also listed with an `:admin` ending, giving `whiteboard:write:file:admin`, `whiteboard:write:import:admin`, `whiteboard:read:import:admin`, `whiteboard:write:project:admin` and `whiteboard:write:project_whiteboard:admin`.

Suppose the app later grows. Letting users download the imported whiteboard file adds `whiteboard:read:file` or `whiteboard:read:file:admin`. Offering a choice among existing projects adds `whiteboard:read:list_projects` for the list and `whiteboard:read:project` for a single project. Editing a project's basic information brings in `whiteboard:update:project`. An undo feature would need `whiteboard:delete:project_whiteboard` to remove whiteboards from the project and `whiteboard:delete:project` to delete the project, which are two distinct scopes. These project scopes, too, each come with an `:admin` variant.